**After I put my first entry in `mcpServers`, the tunnel lost access to an MCP server in its own namespace. What happened? Helm chart, Claude Enterprise MCP tunnel.**

The chart's egress policy has a default rule that allows pods in the release's namespace, and that rule ends as soon as `mcpServers` contains an entry. The same-namespace server was relying on it.

Fix this by listing every one of your MCP servers under `networkPolicy.egress.mcpServers` in `values.yaml`, including those that share the release's namespace. An entry can use pod labels with a namespace, or an IP range, and each form takes a port:

```yaml
mcpServers:
  - {labels: {app: docs-mcp}, namespace: docs, port: 8080}
  - {cidr: 10.0.12.7/32, port: 9000}
```